**Launch is coming and traffic will jump. Who controls the throughput caps on Claude when it's the Google-operated offering?**

Google Cloud does. It manages both rate limits and quotas for Claude Models on Google Cloud (Google managed), the offering that Google operates as part of Agent Platform. A request for more capacity therefore goes through Google Cloud's process.

The page to read is Google Cloud's "Quotas for Anthropic Claude models." It has the details on these limits and explains how to request a quota increase. If you're migrating from Claude Models on Google Cloud (Anthropic managed), read about these rate limits before you move production traffic.